**`claude update` and `claude install [version]`**

Two Claude Code CLI commands manage the installed version. `claude update` moves Claude Code to the latest version. `claude install [version]` installs the native binary, or reinstalls it, and its version argument can be a number like `2.1.118`, the word `stable`, or the word `latest`.

```bash
claude update
claude install stable
```

The second line requests the `stable` version of the native binary.